**`processed_at` on Managed Agents session events**

`processed_at` decides whether the Python reference custom tool loop for Claude Managed Agents (beta sessions API, Python 3.11+, `anthropic` 2.19.0+) regards an event as seen. The loop skips duplicates by `event.id`, but adds an ID to its `seen` set only when the event has `processed_at`. A `user.tool_confirmation` (an allow or deny answer for a tool call) lacking the field is ignored outright, since it is merely queued and the server can still drop it.

```python
if event.id in seen:
    return
if event.processed_at:
    seen.add(event.id)
elif event.type == "user.tool_confirmation":
    return
```